One terminal window does everything for a developer building a warehouse dashboard. In it he talks to the team's self-hosted Claude Managed Agents server with the `ant` CLI, starts containers with `docker compose`, and opens Claude Code to edit the front end.

Those jobs need to be separated. To point `ant` at the self-hosted server, he sets an environment variable to the URL that he gave `cma-server-admin login`:

```bash
export ANTHROPIC_BASE_URL=https://cma.example.com
```

Claude Code and `docker compose` read that same variable, so neither should run in the terminal where it is set. Dropping the variable is not the answer, since `ant` can then send requests to `api.anthropic.com` instead of his server. He keeps one terminal for the self-hosted server, with `ANTHROPIC_BASE_URL` exported and `ant` running there, and uses another terminal without that setting for Claude Code and `docker compose`.